# Troubleshooting: a Claude Code key is in a file outside its scope

**Symptom.** You added a key to a project's `.claude/settings.json` or `.claude/settings.local.json` and don't see the behavior you wanted.

**First check.** Each Claude Code key has a scope listing the files it can go in. `Project` is `.claude/settings.json`, `Local` is `.claude/settings.local.json`, `User` is `~/.claude/settings.json`, and `Managed` is what your organization deploys. Only keys scoped `Any file` can go in all four.

**Keys limited to user or managed settings.** Move these to `~/.claude/settings.json`, or have them deployed as managed settings:

- `autoMode` adds your own allow and deny rules to the auto mode classifier.
- `autoMode.classifyAllShell` turns off the Bash and PowerShell rules in your `permissions.allow` while that classifier reviews commands.
- `askUserQuestionTimeout` lets a question nobody answers auto-continue after idle time.
- `autoContinueAtUsageLimit` waits in the open session and resumes the task automatically after a claude.ai usage limit resets.
- `appendPlugins` runs the organization's mods after every mod a user installs.

**Keys limited to managed settings.** A user file is not an option for these, so the organization has to deploy them:

- `allowedChannelPlugins` replaces the default allowlist of channel plugins that can push messages.
- `allowManagedPermissionRulesOnly` limits which permission rules from developers' settings apply.

**Related symptom: an allow rule seems inactive.** Two of the keys above can explain it. If the rule covers Bash or PowerShell and sits in `permissions.allow`, see whether `autoMode.classifyAllShell` is set. For permission rules in developers' settings generally, ask your administrator whether `allowManagedPermissionRulesOnly` is deployed.